**`--output-format json` with `claude -p --cloud <session-id>`**

Adding `--output-format json` to the Claude Code follow-up command produces a machine-readable result.

```bash
claude -p "your message" --cloud <session-id> --output-format json
```

On success it returns `{ok, session_id, url}`. When the send fails, for example because the cloud session is missing or archived, it returns `{ok: false, session_id, error}`. Configuration errors, such as an unsupported provider or a disabled organization policy, print to stderr without JSON. `--output-format stream-json` isn't supported with `--cloud <session-id>`.